**I've been coding for fifteen years and honestly I'm faster without Claude Code. Why bother?**

For the code you write routinely, you are probably right, and the Claude Code champion kit concedes that point. The leverage is highest on the work that engineers tend to avoid: legacy files, unfamiliar services and test scaffolding. Try Claude Code there instead of on tasks you already handle from habit. You can check the claim yourself with a simple comparison. Choose one tedious task, time it once without Claude Code and once with it, and compare the two results.